On the Admin API create-workspace request, `user_profile_id` takes the customer's user profile ID and binds the Enterprise Frontier Safeguards (EFS) workspace on Claude Platform to that customer. Nothing lets you edit or remove the link later. Never hand the workspace and its user profile to a different customer: that customer's safety data would be written to the original customer's bucket and use the original customer's key.